One access token has one `aud` (audience), so the Claude Office add-in cannot obtain a token covering two APIs. A request such as `api://torii/x,api://other/y` fails or silently honors just one of them. Several scopes on a single resource are fine: they may be separated by commas or whitespace and come back space-joined in the `scp` claim. Where all consented scopes are wanted, `/.default` is the better choice than listing each. These rules apply to the manifest key `entra_scope`.